**Q: I have two `PreToolUse` hooks in Claude Code that each modify Bash input. Do the changes get combined, or does the last one listed win?**

Neither outcome can be relied on. A `PreToolUse` hook rewrites a tool's input by returning `updatedInput`. When multiple hooks do so, Claude Code doesn't merge the rewrites, and it doesn't guarantee which one the tool runs with.

Avoid having more than one hook rewrite the same tool's input. If you need both modifications, make them in a single hook that returns one `updatedInput` containing both changes.